**Knowing that a Managed Agents thread will take no more input**

An agent's thread in a Claude Managed Agents (beta) multiagent session can reach a state in which nothing more can be sent to it. Archiving is one way to get there, an unrecoverable error is another, and for an advisor thread the close of its consultation has the same effect. This differs from idle, where the agent is awaiting input. The signal for the final state is the `session.thread_status_terminated` event, delivered on the primary thread at `/v1/sessions/{session_id}/events/stream`.